**A guide to finding the right Ravio MCP tool by topic**

Ravio appears in the Claude marketplace under the line "Compensation data you can trust, directly in Claude," and its MCP is what links Claude to Ravio's compensation data. The tool names indicate their topics, so a user can start from the job at hand and see which tools match.

**If the job is setting up salary bands,** which are a company's pay ranges, the matching creation tools are `create_bands_from_market`, `create_band_group` and `create_band_location`.

**If a band structure already exists and needs more in it,** two add tools apply. Job titles go with `add_job_titles_to_band_group`, and geographical locations go with `add_geographical_location_to_band_location`.

**If the concern is problems in the bands,** the tool to look at is `get_band_issues`.

**If the question is numerical,** the Ravio MCP has three calculation tools. Hourly pay is the subject of `calculate_hourly_pay`, a vesting schedule of `calculate_vesting_schedule`, and equity upside of `calculate_equity_upside`.

**If the work involves equal value categories,** `create_equal_value_categories` is named for making the categories and `add_role_to_equal_value_category` for placing a role in one.

**If setup or readiness needs checking,** the two check tools are `check_euptd_readiness` and `check_euptd_first_time_setup`.

A request that spans topics touches more than one group. Building bands from market data and then reviewing them for issues, for example, corresponds by name to `create_bands_from_market` and `get_band_issues`.